An average of 250% month-over-month growth in active users is the headline figure in Anthropic's customer case study on Supermetrics, a marketing data company. The number covers the period since a February launch, and the product it measures is the Supermetrics Claude connector. Founder and co-CEO Mikael Thuneberg said that no earlier Supermetrics launch had gained popularity as quickly as this Claude product did.